**Subdomain, Path and Resolves to**

**Subdomain** and **Path** are the values you supply in the Claude Console after selecting an MCP tunnel (research preview) for an agent in Claude Managed Agents. **Subdomain** is the name that your proxy, the routing component inside your network, routes to one specific Model Context Protocol (MCP) server. **Path** is the path that the upstream MCP server expects. The **Resolves to** line then shows the exact URL that results.